**`McpServer` in the MCP TypeScript SDK**

`McpServer` is the object that speaks MCP in a server built on the MCP TypeScript SDK, which can also be used from plain JavaScript. It is imported from `@modelcontextprotocol/sdk/server/mcp.js` and constructed with a `name` and a `version`. A client such as Claude sees those two values when it connects. Anthropic's quickstart "Build your first MCP server for Claude" creates it like this:

```js
import { McpServer } from '@modelcontextprotocol/sdk/server/mcp.js';

const server = new McpServer({ name: 'quickstart-server', version: '1.0.0' });
```